A data analyst at a utility company wants to pull call center figures from Zoom into her team's dashboards. She expected one reporting area in the API, and a coworker's notes mention two.

The coworker is right. The Zoom plugin, a partner-built Claude plugin in Anthropic's knowledge-work-plugins repository, keeps an inventory of the Zoom Contact Center API in its `contact-center.md` reference. That inventory groups operations under tags, and two of its 25 tags concern reporting. The tag index writes them as "Reports V2(CX Analytics)", which has 11 operations, and "Reports(Legacy Reports)", which has 7.

When she searches for the endpoint behind a particular figure, she has both groups to look through. Once she has picked an operation, the reference tells her to check its Zoom API Hub page for the exact scopes before implementing it.